# Glossary: four retry signals in Compliance API responses

Claude Platform's Compliance API tells a client how to proceed through three kinds of response header and one body field.

**`x-should-retry`**
A header read on 500 responses. The value `false` identifies a deterministic failure, which repeats identically however often the request is sent. When a 500 arrives without `x-should-retry: false`, the fault is transient and calls for exponential backoff: an initial 1-second wait, doubled each time, capped at 60 seconds.

**`retry-after`**
A header on 429 responses that gives a number of seconds to wait. Two budgets send the value `1`: the second request budget of the remote session endpoints (remote sessions run in the cloud), and the delete budget for the new projects experience. From either one, `1` is a floor. A second 429 after that wait means that the client should move to exponential backoff.

**`anthropic-ratelimit-*`**
Headers that report a request budget, normally the shared limit of 600 requests per minute per parent organization. They have a blind spot. When the remote session endpoints' second budget refuses a request, whatever values these headers hold belong to the shared limit. They say nothing about the budget that was exhausted, and `retry-after` on that response is not its real reset time.

**`error.details.error_code`**
A body field that separates responses sharing a status and type. The value `transcript_read_server_busy` is one example. It comes with status 429 and type `rate_limit_error`, exactly like a true rate-limit refusal, yet no request budget produced it. Too many large session transcripts are being read at once, and the organization has gone over no limit. Test for the code, since the message wording might change.